Elena manages the workspace tools at a marketing agency, and team leads keep stopping by with questions about the company's Claude organization. One asks how long data is kept. Another wants to know whether there is a record to look back through. A third wonders who can see a project that her team created. Elena has been answering with "let me find out."

These are governance topics, and the Help Center documents each for admins of a Claude organization. The question about keeping data belongs to "Custom data retention controls." The record is covered in "Access audit logs." The question about who sees a project belongs to "Project visibility and sharing." Claude Academy links all three articles in the "Reference" list of its "Set up and govern Claude" page, where Elena can look up the answers.